A draft pull request for the invoice bug has just appeared, CI is green, and Priyanka is tempted to merge it before lunch. She is the backend engineer on review duty, and Claude Tag opened the pull request after a teammate asked it to fix the reported bug.

Two checks come first. Before anyone merges a bug-fix pull request from Claude Tag, someone should read the changed code in the pull request and check that the new test covers the reported case. For Priyanka, that means comparing the test with the failure described in the original report. Claude opened the pull request under its own GitHub account, so branch protection and review rules apply, and the merge decision belongs to an engineer. If she wants a change, she can reply in the thread.